**Does `document_index` restart in each message of a Claude conversation?**

*I send two documents in the first user turn and one more in a later turn. I assumed a citation to the later one would say `document_index: 0`, since it's first in its message. Right?*

That assumption is wrong. In Claude API citations, `document_index` counts from 0 over every document content block in the whole request, regardless of which message holds it. Your first two documents are 0 and 1, and the one added in the later turn is 2.

To map a citation back to its document, walk through all the messages in order, collect every `document` block into a single list, and use `document_index` as the position in that list.